**Uploadfilefordocsimportorattachments**

`Uploadfilefordocsimportorattachments` is the only operation under the File Uploads tag of the Zoom Docs API. It is called with POST on the path `/docs/file_uploads`, relative to the base URL `https://api.zoom.us/v2`. The Zoom plugin's Zoom Docs reference in Anthropic's knowledge-work-plugins repository summarizes it as "Create file upload for docs import or attachments", so the one endpoint covers uploads for either use.

```
POST /docs/file_uploads   Uploadfilefordocsimportorattachments
```